**Who decides that a nonconformance report is closed**

Only the user can decide that a nonconformance report (NCR) is finished, and the record in the plant's quality system stays with its owner to close. What the user can change by request is the Quality Register: after an instruction to close a numbered NCR, the row is read, given `status: closed` plus the `closed_at` and `closed_by` values that the user supplied, and the register is republished. The NCR then drops out of every open count and moves to the closed section. Claude for Manufacturing's `ncr-writeup` skill sets out this procedure.